**Q: Cleaning up old auto-join patterns in Claude Tag. Deleting a row only stops Claude from joining new channels, right?**

It does more than that. When you remove a pattern row from Claude Tag's **Auto-join channels** table, the bundles on that row are detached too. Those bundles had been attaching in every matching Slack channel Claude is in, so channels it joined earlier are affected as well.

The environment that the pattern's rule sets goes with them. An environment carries a setup script, environment variables and a network access level. Before you delete a row, look at which bundles it holds; a row marked **Auto-join only** has none. Editing patterns or a row's bundles requires an Owner of your Claude organization.